**Is everything in `#[Constrained]` just client-side validation?**

*I figured the attribute works like a form validator that only runs in my PHP process after Claude replies.*

That describes only half of it. For structured outputs, the Claude PHP SDK sends five `#[Constrained]` arguments in the schema as API-enforced constraints: `description`, `format`, `const`, `itemClass` and `minItems`. The last one has a restriction, since `minItems` can only be 0 or 1.

```php
#[Constrained(description: 'Where to send the receipt', format: 'email')]
public string $receiptEmail;
```

Both arguments on `$receiptEmail` go to the Claude API as part of the schema. The behavior you pictured applies to the other five arguments, `minimum`, `maximum`, `multipleOf`, `minLength` and `maxLength`. The SDK strips those from the sent schema, appends them to the description, and validates the response against them.